**Q: My error handler assumes that running out of schema compilation time on Claude Opus 5.6 always shows up as a 429. We're moving the app to Amazon Bedrock. Can I keep that logic?**

It needs a change. On Claude Opus 5.6 and Claude Sonnet 5.6, an organization has a share of time to compile JSON output schemas, and the status code for exhausting it depends on the platform. The Claude API reports a 429 with error code `schema_compilation_rate_limit_exceeded`. Amazon Bedrock and Vertex AI report a 529.

A handler that looks only at 429 will miss the condition after your move. When requests with JSON output schemas get a 529 on Bedrock or Vertex AI, consider this limit as a possible cause. It is more likely on those two platforms even with one schema, so send more slowly.